**Generating a tool schema from a Go struct**

Go developers using the Claude Go SDK's beta tool runner, which executes tools on Claude's calls, get the input schema generated from a type. The tool's handler function takes a struct, and reflection turns it into JSON schema. Marking a field mandatory, limiting it to allowed values such as `celsius` and `fahrenheit`, or describing it is done in the field's tags. Next to `json:`, these settings go in `jsonschema:`, and descriptive text may instead sit in `jsonschema_description:"..."`.

```go
type CalculateSumInput struct {
	A int `json:"a" jsonschema:"required,description=First number"`
	B int `json:"b" jsonschema:"required,description=Second number"`
}

type UnitInput struct {
	Unit string `json:"unit,omitempty" jsonschema:"enum=celsius,enum=fahrenheit,description=Temperature unit"`
}
```